**Reading an environment definition line by line (Claude Managed Agents, PHP)**

An environment is a Managed Agents resource with its own ID, which a session receives alongside the agent it uses. This listing creates one with the Anthropic PHP SDK.

```php
use Anthropic\Client;

$client = new Client();

$environment = $client->beta->environments->create(
    name: 'my-dev-env',
    config: [
        'type' => 'cloud',
        'networking' => [
            'type' => 'limited',
            'allow_package_managers' => true,
            'allow_mcp_servers' => true,
        ],
    ],
);
echo "Environment ID: {$environment->id}\n";
```

`new Client()` has empty parentheses on purpose. With no arguments, the client looks for credentials in `ANTHROPIC_API_KEY`, `ANTHROPIC_AUTH_TOKEN` or an `ant auth login` profile. On a development machine this is preferred to writing a key into the file.

`name` and `config` are PHP named arguments, and `config` is a plain associative array.

The key `type` occurs twice, at different depths. The outer one, `'cloud'`, gives the kind of environment. The inner one, `'limited'`, belongs to `networking` and gives the networking mode.

`allow_package_managers` and `allow_mcp_servers` are boolean flags that accompany `limited` networking. They sit inside the `networking` array, are spelled in snake_case, and are both `true` in this listing.

`$environment->id` comes back with the prefix `env_`. A session takes this value through its `environmentID` argument.

The listing shows how to create an environment in code, but the recommended practice is different: describe environments, and agents too, in version-controlled files, and sync those files with the Anthropic CLI command `ant apply`.